**Q: I noticed Asana in the Claude Marketplace. I'm new to all this, so what kind of product is it listed as?**

Asana appears on the Claude Marketplace as an agentic work management platform, with the label "Powered by Claude." Its listing calls Asana "the operating system for human-agent teams." By that description, enterprises use it to run critical work that spans three things: people, AI agents, and business systems. The listing frames this as covering work from plan to outcome, and its headline is about getting people and AI agents to work as one team on an organization's most critical work.